`UserProfile` is the object that the Claude API returns from `POST /v1/user_profiles`. Its `type` field is always `user_profile`. Its `id` field is the profile's unique identifier and begins with the prefix `uprof_`. Its `created_at` field gives the time the profile was created in RFC 3339 format. The excerpt below shows only these three fields.

```json
{
  "type": "user_profile",
  "id": "uprof_...",
  "created_at": "2026-09-10T12:00:00Z"
}
```